Late in the afternoon, an account director gets a client question and needs a presentation in the firm's house style, with charts of the process, before the day ends. PwC partner Ussama Baggili described to Anthropic how his team handles requests like that. They took PwC's proposals and offerings, systemized them with Claude skills and Claude plugins, and packaged the result into one way of working. What came out, in his words, is "essentially an executive assistant in Claude Code." By his account, he can pass it any question and it "spits out a deck with our branding, diagrams, workflows, and content—in minutes." The speed and the range of output are Baggili's own description of the tool his team built, given in Anthropic's customer Q&A about PwC.